**I assumed the Kiwi.com connector for Claude only handles simple economy searches for one traveler on fixed dates. Is that right?**

That assumption is too narrow. According to its listing in the Claude marketplace, the Kiwi.com connector, which adds flight search to Claude, covers more than that. It handles both one-way and round-trip searches. Dates can be flexible, so a search does not have to be tied to fixed days. It accepts multiple passengers, which suits a family or a group traveling together. The listing also says that it supports all cabin classes, so searches are not limited to economy.